**Statistics on an environment's work queue in the Claude API**

For figures about the work queue of an environment as a whole, rather than details of one work item, the Claude API's beta Environments reference offers a dedicated route ending in `/stats`. A GET request to `/v1/environments/{environment_id}/work/stats` returns statistics about that environment's work queue. This operation is named Get Queue Statistics and belongs to the group of Work endpoints.